**Waiting for confirmation before dropping Claude's current client**

A connector's authorization server must go on issuing `ema_issuer:manage` to Claude's present client while a request to switch clients is pending, and that holds until Anthropic confirms. The request itself is an email to `mcp-review@anthropic.com` containing the developer's issuer URL. What it asks for is that Claude run express admin setup, in Enterprise Managed Auth on Team and Enterprise plans, with the `/confidential_client` form of `https://claude.ai/oauth/mcp-oauth-client-metadata`, the form that applies when a server lists `private_key_jwt`.